A freelance developer named Tomás is building a Mac tutoring app with live video on the Zoom Video SDK. His configuration file has an empty slot for the app's identifying credential, and he cannot remember where Zoom keeps it.

The slot is `ZOOM_VIDEO_SDK_KEY`. According to the macOS Video SDK reference in the partner-built Zoom plugin (in the GitHub repository anthropics/knowledge-work-plugins), this environment variable is required, and it is used for the Video SDK app credential pair.

To get the value, Tomás follows this path: Zoom Marketplace -> Video SDK app -> App Credentials. The same location holds `ZOOM_VIDEO_SDK_SECRET`, which the reference also marks as required but for the server only. Once he has copied the key from App Credentials, he sets it as `ZOOM_VIDEO_SDK_KEY`.